Thomson Reuters handled Cowork, Anthropic's agentic product for knowledge work, the way it handles any significant capability, according to CTO Joel Hron: structured evaluation, limited rollout and clear governance expectations. Hron listed its guardrails as least-privilege access through approved connectors, strong data handling standards and human validation for consequential outputs. The company also maintains an active partnership with Anthropic in which it provides enterprise feedback.